Priya, a build engineer, told her agent to stop asking about file changes, yet a command that refreshed timestamps with `touch` and a wildcard was not approved automatically. She suspects a bug.

This is expected behavior in the Claude Agent SDK's `acceptEdits` permission mode, in both Python and TypeScript. The mode auto-approves file edits and filesystem commands, `touch` among them, but Claude Code withholds auto-approval when Claude:

* Works on a path outside the working directory and any added directories
* Writes to a protected path
* Uses `rm` or `rmdir` on a path that Claude Code recognizes as a critical path, as in `rm -rf ~`
* Runs `touch` with, for example, an option, a glob, or a `timeout 5` or `LANG=C` prefix

Priya's wildcard is a glob, so her command falls under the last case.